Dana leads an operations team and is eager to build an agent for site reliability work. She has just watched the guided demo in Anthropic's agent-sdk-workshop repository produce company briefings, and she is tempted to jump straight to the exercise for her own field. Her worry is that if the agent misbehaves there, she won't know whether the unfamiliar scenario or her own configuration caused it.

The `00-warmup` breakout exists for this step. Its purpose is to let you practice assembling an agent from parts, a move the workshop describes as going from "guided tour" to "Lego assembly", on a domain you already know. The domain is company briefings, carried over from the guided demo. After that practice, you switch to a new domain such as support or SRE.

Dana runs `./workshop breakout 00-warmup` first and then moves on to the `sre-agent` breakout.